A Windows developer edits his own user registry, and suddenly he can download anything from the build server, although his organization's central setting forbids downloads. His administrator wants to know how.

The setting is Claude Desktop's `remoteFileDownloads` key (5.1231.0 or later) for SSH hosts and WSL Code sessions, set to `none` in the Enterprise Admin Console. A policy made only of app-behavior keys that holds this key overrides the console. On a Windows device with no machine policy (`HKLM`), a per-user policy (`HKCU`) counts as such a policy, so whoever can write to `HKCU` can set `all` over the console's `none`.

The administrator can deploy the key as machine policy, which users can't edit. While `HKLM` holds the key, Claude Desktop applies nothing from `HKCU`, so she first moves everything in the per-user policy into `HKLM`.